**Forking a conversation with preserved thinking (Claude API)**

A fork is a branch that continues from an existing Claude API conversation. On models with preserved thinking, such as Claude Opus 5.6, the instruction for the branch belongs in the branch's first new user message. It can also go in a `role: "system"` message placed after that user message, on a model that accepts system messages. Thinking blocks can't be moved into a conversation whose history differs, so a conversation of that kind should begin from a summary.